**How badly does it hurt to stay on Claude's 5-minute cache when pauses get more frequent? And do Sonnet numbers tell me anything about other models?**

The penalty climbs quickly. In Anthropic's runs on Claude Sonnet 5.5, with 1 turn in 20 following a pause, the 5-minute and 1-hour prompt cache settings cost roughly the same, within run-to-run variation. With 1 turn in 10 paused, the 5-minute setting was 54% more expensive.

The break-even of about 1 turn in 30 was worked out for Sonnet 5.5 and Claude Opus 5.5, and prices place it in the same range on other models. All current models share the same cache-write multipliers, and a cache read never costs more than a tenth of the input price.